**Design note: OneNote access through the local Microsoft 365 connector**

OneNote is outside the standard read set of Claude Desktop's local Microsoft 365 connector, so reading it means adding an optional scope to the `scope` field of the connector's `managedMcpServers` entry.

*Which notebooks.* Two read scopes differ in reach. `Notes.Read` covers the user's own OneDrive: Claude can list notebooks, sections, and pages there and read a page. `Notes.Read.All` covers notebooks that belong to a team, a SharePoint site, or another user, and Claude can list and read them where the user is able to open them.

*How pages are found.* OneNote offers no search over page text, so Claude locates a page by its notebook, section, title, and date. A request such as "open the planning page from Monday in the Projects section" supplies that kind of information.

*Where it does not work.* OneNote is unavailable when `azureCloud` is `us-gov-high` or `us-gov-dod`. It also conflicts with blocking content by sensitivity label: an entry with a `sensitivityLabels` list makes the connector refuse every OneNote page.

*Rollout order.* Two conditions come before the scope is listed:

1. Every device runs Claude Desktop 19.9903.0 or later. That minimum applies to all four OneNote scopes (`Notes.Read`, `Notes.Read.All`, `Notes.ReadWrite`, `Notes.ReadWrite.All`) and to `User.Read.All`. An earlier version rejects the whole entry.
2. Admin consent for the OneNote scope has been granted in Microsoft Entra. A request for it without consent makes Entra refuse the full token request with `AADSTS65001`.